Redaction of a memory version scrubs the content from a historical snapshot in a Claude Managed Agents memory store (public beta) and leaves the audit trail in place. Exactly four fields are cleared: `content`, `content_sha256`, `content_size_bytes`, and `path`. Everything else on the version stays, including the actor and the timestamps. The Python SDK performs it with this call:

```python
client.beta.memory_stores.memory_versions.redact(version_id, memory_store_id=store.id)
```